Late in a long refactoring session, Daniel scrolls back through his Claude Code conversation and finds that the scrolling feels different from last month. He works in fullscreen rendering, the research preview that reduces flicker and keeps memory flat in long conversations, and he wants to compare old and new behavior without giving that mode up.

Claude Code v2.1.341 or later has a switch for this: `CLAUDE_CODE_NEW_VIRTUAL_LIST`. A value of `0` scrolls the conversation in fullscreen rendering with the earlier code, and `1` uses the rewritten code. Daniel works in Windows CMD, so he runs:

```batch
set CLAUDE_CODE_NEW_VIRTUAL_LIST=0
claude
```

The `set` line prints nothing when it succeeds. To confirm the value, he can run `echo %CLAUDE_CODE_NEW_VIRTUAL_LIST%` in the same shell.